**Three conditions for rolling back a deploy**

Deciding when to undo a deploy can be reduced to three written conditions: the error rate rises above a chosen percentage, P50 (median) latency rises above a chosen number of milliseconds, or a critical user flow fails. The percentage, the millisecond figure and the flow are left as placeholders, written `[X]%`, `[X]ms` and `[Critical user flow]`. They form the Rollback Triggers section of the `/deploy-checklist` template, part of the Engineering plugin in Anthropic's knowledge-work-plugins GitHub repository.